A channel's own **Environment** setting in Claude Tag outranks every channel rule, the rules that choose a self-hosted environment for Slack channels by name pattern. For a public code channel, meaning a Slack channel dedicated to one piece of work, the setting of the channel it was started from also wins over a rule. In addition, a rule does not replace an environment set on the workspace or the **Slack** page when that environment is limited to some members or has been deleted.